"Can I just put a question to it, and can I find what we discussed last month?" That is what Samuel, who owns three fitness studios, wants settled before he tries an automated analyst through Claude.

The Claude marketplace listing for Orion by Gravity, a plugin presented as an autonomous AI analyst, names four tools that deal with conversations. A tool here is a named operation that the plugin provides:

```
ask_orion
create_conversation
list_conversations
get_conversation_history
```

Going by the names, `ask_orion` and `create_conversation` match his first question, about asking and starting a conversation. His second question, about earlier discussions, lines up with `list_conversations` and `get_conversation_history`. All four come with the same plugin, which Samuel can add from its listing page.